Holding a hostname and a secret copied from the Claude Console, a developer of a landscaping quote tool can't tell which container should receive which, and is tempted to paste both everywhere.

In the quickstart for MCP tunnels on Claude Platform (research preview), each value has its own destination. The domain goes into the proxy's config, next to its listen address:

```yaml
listen_addr: ":8080"
tunnel_domain: ${TUNNEL_DOMAIN}
```

The quickstart writes that file from the shell, which fills in the domain. The token reaches the `cloudflared` service as an environment variable:

```yaml
    command: tunnel --no-autoupdate run --url http://localhost:8080
    environment:
      - TUNNEL_TOKEN
    network_mode: "service:mcp-proxy"
```

The port ties the two containers together. The proxy listens on 8080, and `cloudflared` points at `http://localhost:8080` while using the network mode `service:mcp-proxy`, which names the proxy's Compose service.